**A Managed Agents feature that AWS-based teams gained in mid-October 2026**

Teams that reach Claude through Claude Platform on AWS, rather than through Claude in Amazon Bedrock or another channel, picked up an additional Claude Managed Agents capability on October 14, 2026. If a feature comparison written before that day marks it as missing on Claude Platform on AWS, the comparison is out of date. The capability in question is scheduled deployments.